**Lab exercise: predict the events of a weather request**

Read this Anthropic Python SDK program, write down the stream events that you expect from the Claude Messages API, and then compare your list with the trace below.

```python
client = anthropic.Anthropic()

tools = [
    {
        "name": "get_weather",
        "description": "Get the current weather in a given location",
        "input_schema": {
            "type": "object",
            "properties": {
                "location": {
                    "type": "string",
                    "description": "The city and state, e.g. San Francisco, CA",
                }
            },
            "required": ["location"],
        },
    }
]

with client.messages.stream(
    model="claude-opus-5",
    max_tokens=1024,
    tools=tools,
    tool_choice={"type": "any"},
    messages=[
        {"role": "user", "content": "What is the weather like in San Francisco?"}
    ],
) as stream:
    for text in stream.text_stream:
        print(text, end="", flush=True)
```

The tool is defined by three fields: `name`, `description` and `input_schema`, a JSON schema with `type`, `properties` and `required`. The `tools` list and `tool_choice` go straight into `client.messages.stream(...)`.

**Trace of an example `claude-opus-5` response**

1. Index 0 is a `text` block, so the tool call is not the first content. Its `text_delta` events spell out "Okay, let's check the weather for San Francisco, CA:", which is what the loop prints. A `content_block_stop` event closes the block.
2. Index 1 opens with a `content_block_start` event of type `tool_use`. The call ID `toolu_01T1x1fJ34qAmk2tNTrN7Up6` and the name `get_weather` are present, while `input` is still the empty object `{}`.
3. Six `input_json_delta` events follow. Their `partial_json` strings are an empty string, `{"location":`, ` "San`, ` Francisc`, `o,` and ` CA"}`.

**Check your work**

Concatenate the six strings in order. The result is `{"location": "San Francisco, CA"}`, and none of the pieces is complete JSON alone. If you predicted the arguments inside `content_block_start`, or the tool call at index 0, revisit steps 1 and 2.